**What "2 of 5" means on a Claude Code prompt**

A marker like "2 of 5" tells you that multiple permission requests have piled up and that the one in front of you is the second of five. It shows in the case where several requests are stacked. Claude Code added this count to its permission prompt on September 30, 2026, as part of release 2.1.286.